At a shipping company, Oksana maintains a panel that shows the server's time inside a chat. Dispatchers keep typing "check again" to get a fresh value, and she would rather give them a button.

Since the panel is an MCP App (an interactive UI tied to a Model Context Protocol server), it can call server tools proactively with `app.callServerTool()`. The TypeScript method takes a tool name and its arguments:

```typescript
import { App } from "@modelcontextprotocol/ext-apps";

const serverTimeEl = document.getElementById("server-time")!;
const getTimeBtn = document.getElementById("get-time-btn")!;
const app = new App({ name: "Get Time App", version: "1.0.0" });
app.connect();

getTimeBtn.addEventListener("click", async () => {
  const result = await app.callServerTool({
    name: "get-time",
    arguments: {},
  });
  const time = result.content?.find((c) => c.type === "text")?.text;
  serverTimeEl.textContent = time ?? "[ERROR]";
});
```

Every call involves a round-trip to the server, so Oksana needs to design the panel to handle latency gracefully rather than assume an instant answer.